**Field guide: eight candidate patterns**

The Default Attack Surface Reduction stage of the Claude Security plugin's attack-surface-analysis skill for Claude Code tells Claude to look for candidates, meaning code that is reachable in the default configuration but unused by any default functionality. It lists eight patterns to check.

- **Parse-before-check.** Input gets parsed or verified before the code checks whether configuration enables that input type. With parsing first, everything the parser touches is attack surface even when the feature is off.
- **Experimental or complex code reachable without explicit enablement.** Cryptographic parsing and verification of attacker-supplied material is singled out here.
- **Legacy client protocols.** These ship enabled even though no default workflow uses them.
- **Wrong-mode code.** This serves a mode the install is not in. Examples are multi-tenant signup and activation paths on a single-tenant install, and installer and setup UI that remains reachable after installation.
- **Redundant authentication channels.** These are alternate login or credential mechanisms that default functionality never exercises.
- **Enumeration paths.** Several routes to the same identity or metadata deserve particular attention.
- **Administrative and diagnostic conveniences.** Debug endpoints and in-application file editors are the named examples of conveniences reachable by default.
- **Fingerprinting emitters.** These are version strings and metadata that the application volunteers.

Once candidates are collected, Claude is told to rank them by code complexity times exposure. Parsing code that is reachable pre-auth (before authentication) and 0-click (with no victim action) goes first. Under that rule, a parse-before-check flaw in an unauthenticated handler that needs no victim action sits at the top of the list, since it combines a parser's complexity with the widest exposure.